**Q: Should I just use dynamic workflows for everything now?**

No, because a dynamic workflow spawns many subagents and costs more tokens. In the Claude Agent SDK, choose one over a single agent or lead-agent subagents in three situations:

- The task is bigger than one context window.
- You want verification enforced by structure, meaning that the script runs the check.
- The orchestration itself is worth keeping.

A dynamic workflow is a JavaScript script that Claude writes and the Claude Code runtime executes. Fact-checking many claims, document audits, content migrations, research synthesis, and triage queues share a shape that suits it: many pieces, real judgment, and a verification step. It requires Claude Code v2.1.154 or later (Python `claude-agent-sdk` 0.2.90 and up).